**How do I get a CSV from my laptop to a Claude Managed Agents session in Python?**

Start by uploading it with the Anthropic Python SDK's beta files API. Open the file in binary mode and hand the file object to `client.beta.files.upload`:

```python
import anthropic

client = anthropic.Anthropic()

with open("data.csv", "rb") as f:
    file = client.beta.files.upload(
        file=f,
    )

print(file.id)
```

The object that comes back has an `id`, and that ID is what a Managed Agents session references. The session never takes your local path. Uploading is the first of two steps: afterward you pass `file.id` as the `file_id` of an entry in the `resources` list of `client.beta.sessions.create`, which mounts the file into the session.